A freelance bookkeeper serves several crypto clients and worries about running numbers for the wrong company. Before Claude touches anything in TRES Finance, she wants to be sure which organization she is working in.

The tres-cost-basis skill in the TRES Finance plugin for Claude Code puts this check first. Its Step 1, "Authenticate and confirm org", tells Claude to call `get_viewer` with no arguments. The call goes through the `user-tres-finance` MCP server, the TRES Finance MCP connector that the skill requires.

The skill then tells Claude to confirm the organization name with the user if there is any ambiguity. The confirmation is conditional, so it is called for only when the organization is unclear. In the skill's three-step flow, checking the costing strategy and running the cost basis calculation come after this authentication step.